The deals table in the S&P Global funding-digest skill, which lists the most notable funding rounds on its single slide, has a header row with near-black `1A1A1A` fill and white text. The rows beneath alternate between `F5F5F5` and `FFFFFF`. Table cells get no colored fills. If a deal is a down round, meaning it was priced below the prior valuation, a small red text tag "(↓ down)" may appear next to the amount.